Pasted text that carries directional formatting characters, control characters, or runs of invisible characters is refused as a Claude Tag Bundle's instructions, though tabs, line feeds, and carriage returns pass. Non-empty text with nothing visible, like a string of spaces, is refused too. Resending exactly the stored text bypasses those two checks. Size is a separate limit: 10,000 bytes of UTF-8, not 10,000 characters. Each failure is a `400` from Update Bundle in the beta Claude Tag API, which only Claude Enterprise organizations can use.